**I assumed the main Anthropic Java package bundled everything, including cloud platform support and the MCP helpers. Is that wrong?**

It is. In the Anthropic Java SDK, the cloud platform integrations and the client-side MCP helpers are published as separate add-on artifacts, so you declare the one you need as its own dependency.

Two rules apply. First, an add-on goes alongside `anthropic-java` and does not replace it, since `anthropic-java` is the artifact that provides `AnthropicOkHttpClient`. Second, the add-on and the main artifact have to be on the same version. If your project uses `com.anthropic:anthropic-java:3.27.0`, declare the add-on at `3.27.0` too. When you change the version of one, change the other to match.